A student building a semester project wants a narrow corner of Zoom's chat system that she can cover completely in a few weeks, perhaps emoji or reminders. She needs to see how many calls each smaller area contains.

The Team Chat reference in the Zoom plugin from anthropics/knowledge-work-plugins sorts the Zoom Team Chat API into 16 tags, or categories of operations, and counts each one. Beyond the four largest tags, the smaller ones are:

- IM Groups: 8 operations
- Chat Channel Mention Group: 7
- Chat Migration: 7
- Legal Hold: 6
- Chat Files: 4
- Chat Emoji: 3
- Chat Reminder: 3
- Contacts: 3
- Chat Sessions: 2
- Reports: 2
- IM Chat: 1
- Invitations: 1

Chat Emoji and Chat Reminder, her two candidates, contain three operations each.